A client-side throttle for a grant-writing assistant needs one number per kind of cap. Its Claude workspace has a custom request cap and a custom input-token cap, while output tokens were never touched.

The Claude Rate Limits API supplies that table when the workspace list endpoint is called with `include_inherited=true` and Admin API credentials. Within a group's entry, `limits[]` contains each limiter type the organization has a value for on that group, plus any type the workspace overrides. Each type appears once. A stored workspace override takes the slot, and the organization's value fills it otherwise.

One entry can therefore hold both kinds. For the Claude Opus 5.5 group, `requests_per_minute` might read 1000 and `input_tokens_per_minute` 500000 from the workspace, next to an inherited `output_tokens_per_minute` of 800000. If an override exceeds the organization's limit (`org_limit`), the lower of the two is enforced.